To say which disabled Claude API key should be turned back on, a caller places the key's ID, a string such as `apikey_01BcDeFgHjKmNpQrStUvWxYz`, in the URL:

```
POST /v1/organizations/api_keys/apikey_01BcDeFgHjKmNpQrStUvWxYz/enable
```

That segment is `api_key_id`, the only path parameter of the Enable API Key endpoint in the beta organization API. A request may add the string header `anthropic-version`, but the header is optional.